`helm show values` retrieves the default configuration of Anthropic's MCP tunnel Helm chart, which installs the tunnel stack for Claude Platform MCP tunnels (research preview) on Kubernetes. The command below reads chart version 2.1.0 from Anthropic's public OCI registry and writes the defaults to `values.yaml` for editing.

```bash
helm show values \
  oci://us-docker.pkg.dev/anthropic-public-registry/charts/mcp-tunnel \
  --version 2.1.0 > values.yaml
```